An estimator at a job shop receives a request for quote with forty parts on it. One part has no material called out. She worries that this one gap will hold up the whole package.

The quote-build skill in Anthropic's Claude for Manufacturing plugin is written so that it does not. The skill works from the intake form, the structured record of the customer's inquiry produced by the `customer-inquiry-intake` skill. It tells Claude to refuse to proceed on any line item that has no quantity or no material, to quote the remaining lines, and to list what is blocked and why. The skill's own example matches her case: a 40-line RFQ with one underspecified item produces 39 prices and one question, not silence. She gets prices for the complete lines and a stated reason for the one that is held back.